A small podcast company hosts its show-notes agent with self-hosted Claude Managed Agents on Docker Compose. It rotated a possibly leaked encryption key, and now must stop anyone with the earlier key and an old backup from signing workers' tokens. During the upgrade, right after the database backup, the developer runs these commands from the old Compose directory:

```bash
docker compose stop cma-server
echo "DELETE FROM store_config WHERE key = 'worker_token_key';" \
 | docker compose exec -T postgres sh -c 'psql -U "$POSTGRES_USER" -d "$POSTGRES_DB"'
```

On 0.15.0 or earlier, the service to stop is `cma-onprem`. The second command deletes the signing key, and the new release creates another when it starts.

If the upgrade has already happened, the developer stops running work first, runs both commands in the running stack's directory, and starts the new release again from there.